**Two fixes for an MCP host that the environment rejects**

Suppose an agent listed for workflows declares an MCP server at `https://api.githubcopilot.com/mcp/`, and creating the session returns a 400 error. In the Claude Managed Agents beta this happens with a `limited` environment that doesn't allow the host, whether the server comes from the lead agent or from an entry in `subagents.predefined_agents` or `workflows.predefined_agents`. One remedy adds the host to `allowed_hosts`. The other turns the check off by setting `allow_mcp_servers` to `true` in the environment's networking. Those two lists require `multiagent_20261001`, which Amazon Bedrock doesn't support.